The Bota plugin, according to its Claude marketplace listing, answers questions about a user's Bota recordings. A user can ask Claude what was decided, who said what, or what came out of last week's meetings. The listing says the search covers the whole recording history and works by meaning, not just exact words, and that each answer comes with the recording it came from.